Priya runs platform engineering at a logistics company. Her team has a federation rule set up in their Anthropic organization, and a new project has just been given its own workspace. She needs to attach that workspace to the existing rule.

The Claude API endpoint for this is Add Federation Rule Workspace. It is a POST request to the rule's `workspaces` path, with the rule's ID filled in for `federation_rule_id`:

```
POST /v1/organizations/federation_rules/{federation_rule_id}/workspaces
```

Before sending it, Priya needs the right credential. The endpoint requires an OAuth access token with the `org:admin` scope, and Admin API keys are not accepted. She can get a suitable token from `ant auth login --scope org:admin` or from a workload identity federation rule, and then make the POST request with that token.